`ClaudeAgentOptions`, `query` and `ResultMessage`, all imported from `claude_agent_sdk`, run a custom tool in the Python Claude Agent SDK. The options object registers the server and pre-approves the tool, `query` yields messages to an `async for` loop, and a `ResultMessage` whose `subtype` is `"success"` carries the answer in `message.result`. Here `weather_server` is an in-process MCP server from `create_sdk_mcp_server` that holds `get_temperature`.

```python
import asyncio
from claude_agent_sdk import query, ClaudeAgentOptions, ResultMessage


async def main():
    options = ClaudeAgentOptions(
        mcp_servers={"weather": weather_server},
        allowed_tools=["mcp__weather__get_temperature"],
    )

    async for message in query(
        prompt="What's the temperature in San Francisco?",
        options=options,
    ):
        if isinstance(message, ResultMessage) and message.subtype == "success":
            print(message.result)


asyncio.run(main())
```